**Q:** Tried `Container: id` with a bare string in `anthropic.MessageNewParams`. Go says the type is wrong. What type does it want?

**A:** It wants `anthropic.MessageCreateParamsContainerUnion`. The Anthropic Go SDK models `Container` as a union with two variants. `OfString` passes back a container id when no Agent Skills are in use. `OfContainers` takes an `*anthropic.ContainerParams`, which loads skills and, on a later request, carries the container's `ID` beside them.

```go
// id only, no skills
Container: anthropic.MessageCreateParamsContainerUnion{OfString: anthropic.String(id)},

// with skills
Container: anthropic.MessageCreateParamsContainerUnion{
    OfContainers: &anthropic.ContainerParams{Skills: skills},
},
```

In the second form, `skills` is a `[]anthropic.SkillParams`, and the request also needs a code execution tool. Neither variant is beta, so you use them on the regular `client.Messages.New` call of the Claude API.